A GitHub login that was released and re-registered can be recognized by its account id: the login text is the same, but it now resolves to an id other than the recorded one. The inference rests on ids being "stable for the life of an account", in the words of the README for the `owner-liveness-sweep` action in anthropics/claude-plugins-community. That reasoning underlies the action's `identity_changed` finding.